**Checking an edit to long instructions, and splitting token counts**

A Claude for Government administrator revises a few sentences in her agency's **Organization instructions** on the **Config** page. To be sure of what she altered, she pastes the old and new text into two windows and compares them by eye.

Release 2026.12.11.1 made that unnecessary. It added a view of the lines and words that change in **Organization instructions**. The view shows while she edits and again in **Preview impact**, so she can review the differences in either place.

The same release helps with another request on her desk, from a manager who wants token use separated into input and output. It added **Input tokens** and **Output tokens** columns to the tables on the tenant portal's **Analytics** page, where the two figures can be read side by side.